# The `query()` function in the Python Agent SDK

`query()` is the function form of access to Claude Code from Python. A call covers a single exchange, creates a new session by default, and leaves the connection to the SDK, which manages it automatically. Its counterpart, the `ClaudeSDKClient` class, makes the opposite choices: it reuses one session, holds multiple exchanges in the same context, and puts the connection under manual control.

```python
async def query(
    *,
    prompt: str | AsyncIterable[dict[str, Any]],
    options: ClaudeAgentOptions | None = None,
    transport: Transport | None = None
) -> AsyncIterator[Message]
```

The asterisk at the head of the parameter list means that all three arguments are passed by keyword.

- `prompt` is the input, and it has no default. It is either a plain string or, for streaming mode, an async iterable of dicts.
- `options` is the configuration object. When it is `None`, the SDK uses `ClaudeAgentOptions()`.
- `transport` is optional and accepts a custom `Transport` for communicating with the CLI process.

The return type is `AsyncIterator[Message]`. Messages from the conversation are yielded as they arrive, and an `async for` loop collects them.

A bare `async for` or `async with` fragment is not a runnable program. Wrapping it in `async def main()` and calling `asyncio.run(main())` makes it one:

```python
import asyncio
from claude_agent_sdk import query, ClaudeAgentOptions


async def main():
    options = ClaudeAgentOptions(
        system_prompt="You are an expert Python developer",
        permission_mode="acceptEdits",
    )
    async for message in query(prompt="Create a Python web server", options=options):
        print(message)


asyncio.run(main())
```

This program supplies a string prompt and explicit options, and it leaves `transport` at `None`.